**`vaults/team.yaml` and what it controls**

A vault file such as `vaults/team.yaml` lets the Anthropic CLI's `ant apply` create and rename a Managed Agents vault, and no more: the vault is handled purely as a container. Credentials go in separately, through `ant beta:vaults:credentials create` or an SDK, and `ant apply` never reads or diffs them. Take care with `--prune`: removing a vault that way archives it, and archiving purges its secrets.

```yaml
# vaults/team.yaml
display_name: Team vault
```